**Repeated instructions and long procedures in Claude Code**

Suppose you paste the same release checklist into Claude Code again and again, or part of your CLAUDE.md now reads like a series of steps instead of a statement of fact. That material belongs somewhere that loads on demand. Put it in a skill, which is a `SKILL.md` file. Its body is loaded only upon use, unlike what sits in CLAUDE.md, which means lengthy reference text carries almost no cost until the moment it is needed.